Priya has finished building a meal-planning app and has a folder of raw captures taken from her phone. She needs polished store images for both iPhone and Android users, in several languages, and she wants to be able to change them later without starting over.

AppScreens, a plugin listed in the Claude marketplace, is aimed at this job. Its listing describes it as a way to create editable App Store and Google Play screenshots from real app captures. The listing names the stages it covers: templates, benefit-led copy, visual iteration, localization, validated exports and approved store uploads. For Priya, that list runs from picking a layout and writing captions about what users gain, through revising the look and translating it, to exporting the files and uploading them to the stores. The listing page has an "Add to Claude" link for adding the plugin.